The SaaS example for the contract-review skill in Anthropic's Small Business plugin lists a broad data license as a yellow flag, a term to negotiate if possible. The clause grants the vendor a non-exclusive, worldwide license "to use, process, and analyze Customer Data to improve Vendor's products and services." That can cover client project data and may conflict with the customer's client confidentiality obligations. The example recommends limiting the license to aggregated, de-identified data and expressly excluding Customer Data that identifies the customer's clients or projects.